"Unblocking code review with the Claude Agent SDK" is one of the standalone recipes in Anthropic's anthropics/claude-cookbooks GitHub repository. Its notebook is `claude_agent_sdk/pr_review_crew/pr_review_crew.ipynb`. The recipe puts a team of agents on a pull request, and the notebook follows a single pull request through three steps: finding bugs, proving them with failing tests, and fixing the proven ones.